Root cause analysis before any attempted fix is what Brendan MacLean wants from Claude when it investigates problems in Skyline, the 700,000+ line C# protein analysis codebase at the University of Washington's MacCoss Lab. He calls the behavior he is trying to avoid "guess and test" mode. His tool for moving Claude away from it is a debugging skill for Claude Code, one of the skills he uses most, where a skill is expertise packaged in an open format that an agent can load.